**I picked scheduled fetching for my Claude ticket router because it looked simpler. Surely I just run it as often as possible and get speed for free?**

You're right that it's simpler. Scheduled fetching, known as the pull-based approach, is easier to implement than the push-based approach, in which the support ticket system sends webhook events to your routing service. The speed isn't free, however. When the pull frequency is too high, your code might make unnecessary calls to the support ticket system. Turning the frequency too far down creates the opposite problem, because routing might become overly slow. You have to find an interval between those two failures. If neither compromise suits you, the push-based approach is more web-scalable, at the cost of exposing a public endpoint.